**Questions and answers: the Zoom plugin's "Custom UI Video Rendering" example**

*Where is it, and what does it build?*
It is a C++ example in the Zoom Meeting SDK (Windows) skill of the Zoom plugin, under the partner-built folder of Anthropic's knowledge-work-plugins repository on GitHub. The finished app owns a Win32 window, renders SDK video through `ICustomizedVideoContainer`, follows the active speaker automatically, displays a gallery element per participant, and uses `ICustomizedShareRender` for screen sharing.

*How is the Custom UI manager obtained?*
A global SDK function, `CreateCustomizedUIMgr(&pCustomUIMgr)`, produces the `ICustomizedUIMgr`. Passing a listener to `pCustomUIMgr->SetEvent` registers it for destroy notifications. The app includes `zoom_customized_ui.h`, `customized_ui_mgr.h`, `customized_video_container.h` and `customized_share_render.h`, all from `customized_ui/`.

*Does a failed license check stop the app?*
No. The example treats `pCustomUIMgr->HasLicense()` as optional. When the return value is not `SDKERR_SUCCESS`, it prints a warning and carries on.

*How does it learn who is in the meeting?*
It asks the participants controller for a list of user IDs and loops over it, up to a `MAX_GALLERY` cap, building a gallery element for each ID:

```cpp
IMeetingParticipantsController* pParticipants =
    pMeetingService->GetMeetingParticipantsController();
IList<unsigned int>* pUserList = pParticipants->GetParticipantsList();

for (int i = 0; i < pUserList->GetCount() && i < MAX_GALLERY; i++) {
    unsigned int userId = pUserList->GetItem(i);
    // ...
}
```

*What happens when the window changes size?*
Two triggers, `WM_SIZE` and `onLayoutNotification`, cause a new layout. The app calls `pVideoContainer->Resize(clientRect)` so that the container fills the window, and after that it calls `SetPos` on every video element.